**Spelling drill: naming the workspace in eight SDKs**

Moving between the beta SDK clients for Claude Models on Google Cloud (Anthropic managed) means relearning one identifier. The workspace ID, a string with the prefix `wrkspc_`, can be handed to the client in code, where it overrides whatever the environment holds. Its name follows each language's habits.

| Spelling | Languages | Project counterpart |
|---|---|---|
| `workspace_id` | Python, Ruby | `project` |
| `workspaceId` | TypeScript, PHP | `project` |
| `WorkspaceID` | Go | `Project` |
| `WorkspaceId` | C#, on `GoogleCloudClientOptions` | `Project` |
| `.workspaceId()` | Java | `.project()` |
| `.workspace_id()` | Rust | `.project()` |

Go and C# are the easiest pair to confuse: Go ends in capital `ID`, C# in `Id`.

The last two rows are methods because Java and Rust use builders. Each builder starts by loading the environment, and the chained calls replace individual values. Java begins from `GoogleCloudBackend.builder().fromEnv()`; Rust begins from `google_cloud::ClientBuilder::from_env()`.

Try these before reading the answers.

1. A PHP developer writes `workspace_id`. What should it be? *`workspaceId`.*
2. A Rust service must override only the project. Which call? *`.project()` on `google_cloud::ClientBuilder::from_env()`.*
3. A Java service chains only `.workspaceId()`, and neither `ANTHROPIC_GOOGLE_CLOUD_PROJECT` nor `GOOGLE_CLOUD_PROJECT` exists. Where does the project come from? *From Application Default Credentials, Google's credential lookup, provided that kind of credential includes a project. If it doesn't, set a variable or add `.project()`.*